**Q: I've been swapping tools and sub-agents in and out of my Freeform build in the agent-sdk-workshop for ages. I figured finding the right mix of components was the main job. Is it?**

Usually it isn't. For the Freeform breakout in Anthropic's agent-sdk-workshop, the advice is to iterate on the prompt more than on the components, meaning the tool categories and sub-agents you enable in `config.py`. In most cases that selection stabilizes quickly, and the real work is prompt tuning. Once your set of components covers the use case, spend most of your rounds revising the system prompt and rerunning `./workshop breakout freeform` from the repo root. The system prompts in the other breakouts' configs are worth reading for patterns.